**Q: We log the agent's commentary for our ops dashboard, and there are gaps right where it launches scripts. Are we dropping events?**

Probably not; the events may never have existed. With async tools in Claude Managed Agents (beta, header `managed-agents-2026-04-01`), text that the agent writes in the same response as a script or a wait might have no `agent.message` event at all. A listener that captures everything can still show silence at those points.

If the dashboard needs a status update while scripts are open, send a `user.message` that asks the agent for a report, such as "Summarize what has finished so far." Asking makes a report more likely, but it is not a guarantee.